**Which existing MCP extensions change only with a core revision**

Two existing Model Context Protocol (MCP) extension repositories have published specifications that cannot be edited at their maintainers' chosen moment. Once the lifecycle proposal became Final, their changes had to wait for a revision of the core protocol. Readers find these specifications under `specification/stable/`, the directory that marks the Stable stage. The two repositories are `ext-apps` and `ext-auth`, and the classification comes from SEP-3392, Extension Lifecycle, created on 2026-09-25.